The Go path `github.com/anthropics/anthropic-cli/v2/cmd/ant` is the one to use when installing the Claude API's `ant` CLI from source. Passing it to `go install` requires Go 1.26.11 or later.

```bash
go install github.com/anthropics/anthropic-cli/v2/cmd/ant@latest
```

The resulting binary lands in `$(go env GOPATH)/bin`. That directory has to be on `PATH`, so add it when it is missing:

```bash
export PATH="$PATH:$(go env GOPATH)/bin"
```